**Q: My understanding is that srt on Windows hides cargo's `credentials.toml`, but a token placed in `config.toml` would be exposed. Have I got that right?**

You have. Under the profile read grant in the Anthropic Sandbox Runtime's Windows alpha, cargo's `credentials` and `credentials.toml` stay unreadable. They are denied on the files themselves, whatever names the directory, so an operation that needs a registry token fails inside the sandbox.

Cargo's `config.toml` stays readable, much like npm's `.npmrc`. A registry token written there instead of in `credentials.toml` is readable to sandboxed commands.